**Several people messaging Claude together in Slack**

When several colleagues share a Slack conversation with Claude outside any channel, the organization is billed and Claude acts through its own service accounts. The access available is what the workspace and the organization grant, so access given to a single channel doesn't carry over. Work that a participant's own connectors do for that participant's request is the exception, running under that person's name and permissions. Claude Tag, offered on Team and Enterprise plans, treats this kind of conversation, a group DM, like a channel.